**I'm new to cloud sessions in Claude Code. One of my routines just didn't run and I have no idea why. Where should I look?**

Open that routine's page. The Claude Code 2.1.302 release (October 16, 2026) added a banner there for cloud sessions that says why the routine's last run didn't start.

One reason the banner can give is that your organization reached its limit on concurrent cloud sessions, meaning the number of them running at the same time. That is one example of what it reports, so read the banner for your own case. It describes the routine's last run.